Pushing an MDM (mobile device management) profile or running a bootstrap server is no longer required for managing Claude Desktop on third-party clouds, according to Anthropic's announcement of September 8, 2026. Both approaches continue to function, so an organization that relies on one of them can keep it. Admins who would rather skip those steps have an optional alternative in beta, a web console named the Enterprise Admin Console.